Before a coding agent reports that a part of Anthropic's "Ship Your First Managed Agent" workshop is finished, the part has to pass a test against the live API. AGENTS.md makes this the agent's own duty, done without being asked and repeated after each fix until the result is PASS rather than FAIL. A three-bullet summary follows, covering the change made, the Claude Managed Agents concept involved and the place in the dashboard where it shows. The test is run with `python check.py --part N`, where N is the part number.